Before typing anything, an event planner named Chloe wants a rough way to guess how much Claude model a job needs. Today's list has a guest-name cleanup and a full concept for a three-day conference.

Two questions give an early sense: how long would the work take without AI, and how clear is the correct output? Longer projects and less clear outputs are where a more capable Claude model, such as Opus or Fable, tends to help most. The name cleanup is short and has an obvious right answer. The conference concept would take her days and has no single correct form, so it points toward the more capable end. Other factors matter too: the stakes of the work, how easily Chloe could verify it herself, and how quickly she needs a response. Trying a model and inspecting the result remains the best test.